**Same chat appears in two incremental runs, but a renamed one never did**

*Our Claude Enterprise sync resumes the Compliance API chat list from a saved cursor with `order_by=updated_at`. I see repeat IDs, and a rename got missed. What's the rule?*

Both observations fit how the list works. A chat moves ahead of your saved cursor, and so shows up again, in three cases: it receives a new message, it is moved into or out of a project, or it is deleted in claude.ai. Other edits carry no such guarantee, and a rename is one of them.

Handle the repeats by processing results idempotently, keyed by chat `id`, so that seeing a chat twice updates one record. If the returning chat has `deleted_at` populated, mark it deleted.